A moving company's route planner logs each agent job as either "finished" or "cancelled by dispatcher." The developer reads the reason attached to the agent's pause, and every cancelled job lands in the "finished" column.

Claude Managed Agents (beta) reports both cases the same way. After the agent applies a `user.interrupt`, the turn ends with a `session.status_idle` event, the signal that the agent has stopped and awaits input. Its `stop_reason.type` is `end_turn`, exactly the value a turn gets when it completes on its own. The distinguishing clue is the `user.interrupt` event, which appears on the stream, so the planner can mark the job cancelled when it sees that event.

The idle event also isn't guaranteed. If workflow runs are open, the interrupt ends none of them, and a run that's running can keep the session `running`. In that case `session.status_idle` might not arrive, and code that blocks on it could keep waiting.